CLUE (Claude Looks Up Evidence) is the detection and response platform that Anthropic's Detection Platform Engineering team built with Claude Code. According to Anthropic's article "How Anthropic's cybersecurity team built a threat detection platform with Claude Code", CLUE automated roughly 12,000 queries and 27,000 tool calls, based on 30 days of usage. Anthropic estimated that doing the same work by hand would have taken 1,870 hours, or 234 person-days. These results were generated using Claude Sonnet and Opus models.